**In a Claude Managed Agents session, what actually executes my own TypeScript functions?**

*I have a few custom tools written as plain functions and can't tell which piece calls them once a session is involved.*

The piece you're after is the session tool runner. It is the form that the SDK tool runner takes when you use Claude Managed Agents, and the TypeScript SDK includes it, as do the Python and Go SDKs. When a session makes a custom tool call, the session tool runner runs your tool for that call. It does not steer the conversation, because the session runs the agent loop itself. Tool runner support for Managed Agents is in beta, covers all models, and is offered on the Claude API and Claude Platform on AWS.